**Sorting, labeling, and pulling out fields at scale**

Deciding which queue a message belongs in, assigning a category, extracting values from a scanned form, and finishing a small task as a subagent have something in common: they tend to run in large numbers, and delay matters. Anthropic built a model for this profile, one that takes text and images in and returns text. That model is Claude Haiku 5.5, released October 7, 2026, with the Claude API model ID `claude-haiku-5-5`.